A technical writer named Hana is drafting a one-page cheat sheet for engineers who write their own Claude Code slash commands. She needs to know which settings can go in the block at the top of each command file.

That block is called frontmatter, and the example-command skill in the example-plugin of Anthropic's anthropics/claude-plugins-official repository lists five fields that skills in the `skills/<name>/SKILL.md` layout support:

- `name`: the skill identifier, which matches the directory name
- `description`: a short description shown in /help
- `argument-hint`: hints for command arguments shown to the user
- `allowed-tools`: pre-approved tools for the skill, which reduces permission prompts
- `model`: an override for the model, such as "haiku", "sonnet" or "opus"

Hana notices that the example file's own frontmatter sets four of the five. It uses `name`, `description`, `argument-hint` and `allowed-tools`, and leaves `model` out.